**Q: I assumed the output layout on a Zoom Scribe batch job takes the same values as the input mode, so SINGLE, PREFIX or MANIFEST. Does it?**

Not quite. In Zoom AI Services Scribe, the output `layout` accepts `SINGLE`, `PREFIX` or `ADJACENT`, while `MANIFEST` belongs to the input `mode`. The two lists share `SINGLE` and `PREFIX` and differ in the third value. According to the Zoom plugin's Scribe API reference, the `output` object of a batch job submitted with `POST /aiservices/scribe/jobs` also has `destination`, `uri` and AWS credentials under `auth.aws.*`. The `output` object is one of three required top-level fields, with `input` and `config`.